**Q: In the Claude Code extension for VS Code, `/usage` used to print my session cost as text. Now a dialog pops up. Did I break something? Also, where does dictation get its language?**

Nothing is broken. Claude Code 2.1.120 (April 28, 2026) changed the VS Code extension so that `/usage` opens the native Account & Usage dialog instead of returning the session cost as plain text.

The same release made voice dictation in VS Code respect the `language` setting in `~/.claude/settings.json`, so that is the place to set it. Version 2.1.121, also dated April 28, 2026, added a fallback: when no Claude Code language is configured, dictation respects the `accessibility.voice.speechLanguage` setting.